A vendor sells a museum audio-guide scriptwriter that customers deploy on whichever cloud they already use. The product researches an exhibit carefully and then eases off for small edits. The vendor wants to test against one model rather than keep a table of exceptions.

Per-message effort supplies that behavior. This Messages API beta changes the effort level mid-conversation through a `role: "system"` message with empty `content` and `output_config.effort`.

Claude Opus 5.5 is the one model listed for it on every platform offering the feature:

- Claude API
- Claude Models on Google Cloud, Anthropic managed and Google managed
- Microsoft Foundry, hosted on Anthropic and hosted on Azure
- Amazon Bedrock and Amazon Bedrock (`bedrock-runtime`)
- Claude Platform on AWS

One difference still needs handling. The value `mid-conversation-output-config-2026-07-01` is normally a beta header, but on `bedrock-runtime` it goes in the `anthropic_beta` array of the request body.